CoinMarketCap is a plugin listed in the Claude marketplace, where its page carries an "Add to Claude" button. Its tagline reads "Real-time crypto market and on-chain data analysis." The listing calls the toolset CoinMarketCap MCP and says that it "provides professional tools for comprehensive cryptocurrency market analysis." The page then names the areas covered, from price quotes and technical analysis to news, on-chain metrics and derivatives data.